**A conversation about whose name is on the gateway token**

Two engineers were planning credentials for a model gateway behind their self-hosted Claude Managed Agents server.

**Ines:** The gateway has an Entra ID app registration. I'd set `supplier: azure` and give `scope` the registration's application ID URI plus `/.default`, as in `api://11111111-2222-3333-4444-555555555555/.default`.

**Tomas:** The plain application ID followed by `/.default` works too. Just never name another resource there, or whoever operates the gateway could use the token to act as our server at that resource. Does the gateway need to tell users apart?

**Ines:** It does. It tracks usage per person.

**Tomas:** Then `azure` won't do. Its token names the server's Azure identity and no person. We need `oauth_exchange`, where the server first calls an HTTP callback that we build, gets a signed assertion back, usually a JWT, and then swaps it at our OAuth token endpoint for the access token.

**Ines:** How does the callback learn who the user is?

**Tomas:** From `principal` in the request, which is the caller that created the session. For single sign-on, `issuer` is the caller's `issuer_url` and `subject` is their subject.

**Ines:** And for jobs that use the server API key?

**Tomas:** Those arrive as `{"issuer": "cma", "subject": "server"}`.

**Ines:** Could one user's token get used for someone else's session?

**Tomas:** That depends on `reuse` in the callback's `200` reply. With `{ "assertion": "<signed JWT>", "reuse": "session" }`, only the requesting session can use the token, and `session` is the default. The other value, `deployment`, shares the token among sessions, so we return it only for a token that names the organization and no person.

**Ines:** Our tokens name users, so those get `session`.